To set up context for one M&A deal, Claude is told to find out who is involved, where the documents are and what the timing is. It asks for a code name, the target or acquirer, the deal lead, and the outside counsel firm with its lead contact. It also asks for the virtual data room (VDR) folder path or URL, signing and close dates where known, thresholds that differ for this deal, and whether the user is buy-side or sell-side, since that may depart from the house default. These questions make up `/corporate-legal:cold-start-interview --new-deal` in Anthropic's corporate-legal plugin, in the claude-for-legal repository.